**A compatibility mode for the TypeScript Agent SDK sandbox**

For compatibility, the TypeScript Agent SDK offers a nested sandbox that is weaker than the regular one. It is an opt-in: the flag that controls it has the value `false` when omitted. The flag sits among the other sandbox controls in the `SandboxSettings` object, which you hand to `query()` through the `sandbox` option, and it is named `enableWeakerNestedSandbox`:

```typescript
sandbox: {
  enabled: true,
  enableWeakerNestedSandbox: true
}
```